**Can this change be undone, and should a tool result be able to cause it?**

Those two tests decide how to treat an MCP tool that changes data in Claude Managed Agents (beta). Picture an agent that reads files from a repository or results from an MCP server, then changes records through an MCP tool. If the change is permanent, each call should wait for approval. The same holds if wording inside a tool result should never be sufficient to set the tool off. Keep the enabled tools to those the job needs, and give each tool that meets either test the `always_ask` policy.